Showing versus rotating separates the two leak procedures for a research preview MCP tunnel in claude.ai when your organization has no access to MCP tunnels. A token that allows only rotation leads to the **Beta token** steps. One whose value you can display leads to the steps for "This is a beta tunnel," which archive the tunnel permanently. On research preview tunnels generally, go by the banner or token and ignore the **Beta** badge. The token that such an organization sees is labeled **Tunnel token**.